The tool named `axt-verify` comes from Anthropic and is open source, with its code hosted at https://github.com/anthropics/axt-verify. It verifies the Access Transparency transparency log, a beta feature for eligible customers that keeps an append-only, cryptographically signed record of `anthropic_access` and `cmek_preserve` events and is read through the Compliance API. The tool needs `ANTHROPIC_COMPLIANCE_ACCESS_KEY` and ends with exit status `2` when it is absent. Passing `--save FILE` writes out, verbatim, the checkpoint (the log's signed commitment to its entries) that a run verified.